**Agents whose model or advisor model is retired**

An agent version in Claude Managed Agents (beta) can't start sessions once a model that it uses is retired, whether as the main model or as the advisor model (the second model it consults). Creating a session with that version returns a 400 error. The remedy has up to three parts:

1. Update the agent.
2. Resend the model settings to keep, such as `effort`, `speed` and `inference_geo`.
3. If sessions are created with a pinned version, pin the new one.